Claude Models on Google Cloud comes in a Google-managed form and an Anthropic-managed form, and Go code is set up differently for each. With the Anthropic-managed form, the Anthropic Go SDK offers a beta client built by `googlecloud.NewClient(ctx, cfg)`. With the Google-managed form, you choose between `vertex.WithCredentials(ctx, region, projectID, creds)`, which takes credentials as an argument, and `vertex.WithGoogleAuth(ctx, region, projectID)`. The matching import paths are these:

```go
import (
	"github.com/anthropics/anthropic-sdk-go/v2/googlecloud" // Anthropic managed
	"github.com/anthropics/anthropic-sdk-go/v2/vertex"      // Google managed
)
```